To keep deployment tidy, a developer on a warehouse inventory assistant plans to mount one token file, point every variable at it, and load it once at startup. The service both calls the Claude API and sends customers to approve paying for their own usage.

Linked billing, in beta on the Claude API, involves two JWTs. The client assertion goes with requests to `auth.claude.com` and is issued for the app's **Expected audience**. The federation JWT lets SDK and CLI code authenticate as the operator service account, the developer's own sending identity. These two usually need different audiences, so they belong in separate files: `CLIENT_ASSERTION_FILE` names the first, and `ANTHROPIC_IDENTITY_TOKEN_FILE` names the second. Loading once is also the wrong pattern for the assertion. The JWT in that file rotates, so code that uses `CLIENT_ASSERTION_FILE` reads the file again for each request.